The typography guidance in the data-visualization skill, part of Anthropic's Data Analyst plugin, covers three kinds of chart text besides titles. Axis labels must be readable, which means never rotating them 90 degrees if that is avoidable, and shortening or wrapping them instead. Data labels add precision and go on key points, not on every single bar. Text annotations call out specific points.